# Questions and answers for MCP client authors: handling tools

The answers apply to Model Context Protocol (MCP) specification version 2026-07-28.

**What is the client's role in a tool call?**
It sits between the LLM and the server. The client discovers tools with `tools/list`, and once the LLM has picked one, it invokes the tool with `tools/call`. The server's result goes back through the client to the LLM for processing.

**Does every listed tool get passed along?**
That depends on the transport. A tool parameter can carry `x-mcp-header`, an annotation that mirrors its value into an HTTP header. A Streamable HTTP client MUST drop any tool whose `x-mcp-header` value breaks the constraints, and SHOULD log a warning with the tool's name and the reason. The remaining tools stay usable. A client on stdio or another transport MAY ignore the annotation altogether.

**Can tool `annotations` be believed?**
Only when the server is trusted. These optional properties describe how a tool behaves, and a client MUST otherwise regard them as untrusted.

**What if two servers both offer `search`?**
This can happen, because uniqueness of tool names is scoped to a single server. The client SHOULD disambiguate, for instance with a server identifier as a prefix. The `name` in `serverInfo` SHOULD NOT serve this purpose, since nothing guarantees that it is unique across servers.

**Which subscription does a tool-change notification belong to?**
A `notifications/tools/list_changed` message, sent to clients that opened a `subscriptions/listen` stream with `toolsListChanged: true`, states its subscription in `params._meta`:

```json
{
  "jsonrpc": "2.0",
  "method": "notifications/tools/list_changed",
  "params": {
    "_meta": {
      "io.modelcontextprotocol/subscriptionId": "listen-1"
    }
  }
}
```

The key to read is `io.modelcontextprotocol/subscriptionId`, and its value here is `listen-1`.